**Counted successfully, rejected on send**

A developer may get a token estimate for an image and then see the Claude Messages API refuse that very image for exceeding its request limits. The two results do not conflict. The estimate was derived from the image's dimensions, and the image was never fully processed to produce it. This is how the Token counting endpoint handles images, so its success should not be read as proof that a Messages request will be accepted.